**Timeline of a Full Protocol Mode run in the clinical-trial-protocol-skill**

This is the order of events laid out by the clinical-trial-protocol-skill in Anthropic's life-sciences repository when it produces a complete protocol for a medical device or drug.

**Startup.** The skill's orchestrator instructs Claude to show the welcome message first, then ask the user for a yes/no confirmation of readiness and wait for it. Once confirmed, Claude is to move directly into the workflow and run the subskills sequentially. A subskill is the file of instructions for one step, and Claude is told not to pre-read these files. Each is loaded on demand when its step executes, since reading all of them up front wastes context and memory.

**Steps 0 and 1.** Device or drug information is collected, and then similar trials, FDA guidance and published protocols are researched.

**Step 2, Protocol Foundation.** Protocol sections 1-6 on foundation, design and population are written to `02_protocol_foundation.md`.

**Step 3, Protocol Intervention.** Sections 7-8, the intervention details, go to `03_protocol_intervention.md`.

**Step 4, Protocol Operations.** Sections 9-12 on assessments, statistics and operations are saved in `04_protocol_operations.md`. During this same step the complete protocol is concatenated into `02_protocol_draft.md`. Despite its `02` prefix, the draft is assembled in Step 4.

**Step 5, Generate Protocol.** The run ends with a professional file ready for stakeholder review.

**When earlier work exists.** The markdown files above are waypoints, saved in the `waypoints/` directory, and the workflow automatically handles resuming from waypoints that already exist.